**Q: I'm new to this. The intake for the employment-legal international-expansion skill asks which roles we're hiring. Why does that matter, and what if I can't answer every question?**

The intake of that skill, in Anthropic's claude-for-legal repository, explains that job function matters in international hiring. Its example is that "a sales rep closing deals creates different legal exposure than an engineer writing code." That is the reason it asks about roles and not only about headcount. Incomplete answers are acceptable. The intake prompt asks you to answer what you can and notes that "gaps in the answers are themselves useful data."